An academic principal investigator has already alerted the sponsor about a bad outcome in her trial. Now she must decide whether her hospital's ethics board needs its own notice, and by when.

Anthropic's clinical-trial-protocol skill names three kinds of events reportable to the institutional review board (IRB): serious adverse events (SAEs) that are both unexpected and related to the intervention, deaths, and protocol deviations involving increased risk. Reports go through the IRB submission portal or by email.

The skill does not fix a universal deadline. Timing follows the IRB's requirements, which it describes as typically within 5-10 calendar days for unexpected related SAEs, so her own board's rule governs. Separately, a summary of all SAEs goes into the annual continuing review. A protocol generated by the skill is preliminary and does not constitute an IRB determination or approval.